**Q: Besides budget caps, any knob to make a read-only review agent cheaper? Claude Agent SDK, Python.**

Yes, the `effort` option. It is a cost lever in addition to the `max_turns` and `max_budget_usd` bounds, and Anthropic's recommendation for agents that only read files is `"low"`. The scheduled repository reviewer in the Claude Cookbook is exactly that kind of agent: it reads a repository and returns a verdict and findings without changing anything, so `"low"` is the recommended setting for it. You can follow the `cost_usd` figure in the reviewer's summary line over a few cycles afterward, bearing in mind that it is a client-side estimate and not billing data.